**One variable name, two nested loops**

In a script for an e-learning company, the outer loop lists sessions and the inner loop fetches each transcript. Both write their continuation value to a variable called `token`, and requests begin failing with a 400 `invalid_request_error`:

```text
The page parameter is not a valid cursor for this request.
```

The Claude Compliance API sends this body from both paginated endpoints for local sessions (those on users' machines), the list and the messages endpoint, whenever it cannot decode `page`. Here the shared variable hands one endpoint a token that the other issued. The same body appears for a token truncated or altered after storage, and for one issued under a different parent organization. On the messages endpoint it also appears when the token belongs to another session or sort order.

Separate variables solve it: each loop passes back only the `next_page` value that its own endpoint returned.